The product owner of a pharmacy-stock reordering agent on Claude Fable 5.2 reads a list of six fixes for lost reasoning and can't tell which are live, which are ideas, and which might alter the agent's answers.

A preserved-thinking migration, which removes the history edits that make the Claude API drop or reject earlier `thinking` blocks, gives every change one of three tags:

- *applied and measured*: break share and first-break turn are shown before and after, plus the eval score where an eval exists.
- *proposed*: the expected effect is stated.
- *needs an eval*: the change is a behavior-affecting kind with no eval, safety fixes aside.

For the third group, a minimal eval uses a frozen set of 20-30 real conversations, a cheap per-conversation judgment such as golden outputs or a short rubric, and a runner reporting pass rate beside break share.